**I was about to call `plugins.list()` on a Claude Tag bundle and then `plugins.delete()` with a plugin ID, like I do for other resources. Same for repositories. That works, right?**

No, neither method exists there. In the Anthropic Python SDK, the beta resources `client.beta.organization.claude_tag.bundles.plugins` and `client.beta.organization.claude_tag.bundles.repositories` each offer exactly two methods, `retrieve` and `update`. You won't find `create`, `list` or `delete` on either of them.

They also don't address individual items. Both methods take the `bundle_id` and no plugin ID or repository ID, so the call targets the bundle's plugins or repositories through the bundle itself:

```python
client.beta.organization.claude_tag.bundles.plugins.retrieve(bundle_id)
client.beta.organization.claude_tag.bundles.repositories.update(bundle_id, **params)
```